# The minimum `oidc` block for the Claude apps gateway

The Claude apps gateway signs developers in through an identity provider (IdP) over OpenID Connect (OIDC). The `oidc` block of `gateway.yaml` describes that connection, and two of its fields are always required. `issuer` is the OIDC discovery base, and it has to serve a discovery document at `/.well-known/openid-configuration`. `client_id` comes from the OAuth client that you registered with the IdP.

```yaml
oidc:
  issuer: https://idp.example.com
  client_id: claude-gateway
  client_secret: ${OIDC_CLIENT_SECRET}
```

Whether `client_secret` is needed depends on `token_endpoint_auth_method`, the field that says how the gateway authenticates to the IdP's token endpoint. Three values are accepted: `client_secret_basic`, `client_secret_post`, and `private_key_jwt`. With the field unset, the gateway looks at what the IdP advertises and chooses one of the two `client_secret` methods, so the secret is required. With `private_key_jwt`, the gateway uses certificate client authentication: `client_secret` is left out, and a `client_assertion` block supplies `private_key_pem` and `certificate_pem`. That block requires v2.1.284 or later.

An `http://` issuer is accepted, but production deployments should use HTTPS. Loopback issuers are a separate case. The gateway's SSRF (server-side request forgery) guard rejects a value such as `http://localhost:8081` unless the gateway's environment has `CLAUDE_GATEWAY_ALLOW_LOOPBACK=1`.

One protection needs no configuration. `use_pkce` defaults to `true`, so the authorization request carries a PKCE challenge that uses the S256 method. The only reason to set `use_pkce: false` is an IdP that rejects PKCE for this confidential client.